**Splitting an agent into two halves**

One half of a browsing agent holds sensitive material: the API key and the conversation with Claude. The other half loads webpages. Keep them apart by running the API-calling code outside the browser's container. The browser side should have as little privilege as possible: a non-root account, a read-only root filesystem if the browser tolerates one, and a container or VM dedicated to a single session. This arrangement is the browser host isolation recommended for the browser toolset, a beta class in the Claude Python and TypeScript SDKs.